**Q: Is `pending_configuration` an error? I just registered a bucket via the Claude Admin API, and `setup_template_version` is null too.**

Both values are normal for a newly registered bucket in Enterprise Frontier Safeguards (beta) customer-owned storage. Registration returns an External Storage, Anthropic's record of your bucket. For Google Cloud it looks like this:

```json
{
  "type": "external_storage",
  "id": "estrg_01SDCCSbTxrXDpWc1phhtcfK",
  "display_name": "Claude retention",
  "user_profile_id": null,
  "provider_config": {
    "type": "gcp",
    "project_number": "123456789012",
    "bucket_name": "acme-claude-retention",
    "region": "us-east5"
  },
  "status": {
    "type": "pending_configuration"
  },
  "setup_template_version": null,
  "created_at": "2026-10-08T17:00:00Z",
  "updated_at": "2026-10-08T17:00:00Z"
}
```

Hold on to `id`, because later setup steps use it. The status becomes `available` once you have applied the Terraform file, activated the bucket and every one of Anthropic's checks has passed.